Public, reproducible data underlies the checks in Anthropic's Claude for Healthcare fraud-detection skill. The collection covers Medicaid policy text described as 51-state, ownership data, benchmarks for Part B, Part D and DME, MCD coverage, revoked and opt-out lists, the LEIE exclusion list, PFS RVU values and NCCI tables. Everything is stored in a versioned file called `reference.duckdb`, which is built by the script `fetch-reference.js`.